**Every profile is unlinked, yet the link is refused**

A developer searches the User profiles page, sees no **Linked** profile for the customer, and still has a refusal saying the organization is taken. One possible explanation is a selection mistake: the organization chosen may be that of a different customer of the same developer. A repeat approval is the remedy, and this time the person checks the organization they pick. In the Claude Platform OAuth linked billing beta, the refusal is `user_profile_already_linked`, and its `error_description` begins `This organization already has an active connection`.